**The `*` value in `match.hosts`**

`["*"]` is the `match.hosts` value that makes a Claude Tag Bundle Domain allow every host. A Bundle Domain is a network rule of a Bundle, edited through the Claude API's beta Update Bundle Domain endpoint. Two limits apply to the bare `*`: it cannot appear in a block rule, and it cannot be listed next to other hosts.

```json
{"match": {"hosts": ["*"]}}
```